**Mods and their hooks in Claude Code 2.1.304**

A mod in Claude Code, Anthropic's agentic coding tool, works through hooks that run on named events. Version 2.1.304 changed two of those events, `tool.check` and `settings.read`, and changed how a mod author learns whether a hook ran.

*The `tool.check` event.* A mod's answer to this event could now carry `decider: "person"`. An ask marked this way can be approved only by the permission dialog or by a host's callback. Where nobody can be asked, the ask is refused, and the refusal gives the mod's reason. The event itself gained `e.isReadOnly`, which is set when the tool call is read-only.

*The `settings.read` event.* Hooks on this event were changed to receive each settings layer and to rewrite the merged settings. A managed mod can therefore turn an organization's setting into a ceiling. The changelog names `cleanupPeriodDays`, the value that the retention sweep uses, as one such setting.

*Seeing which hooks ran.* When a plugin that runs first skips one of the user's mod's hooks, the transcript now shows a line that names the event and the plugin. The same release removed from `claude plugin validate` the notes that had predicted where a mod's hooks would run.

*Drawing in the editor.* The VS Code extension added mod drawing in the chat panel for sessions on Amazon Bedrock, Google Vertex AI and Microsoft Foundry, for sessions behind an LLM gateway, and for sessions with telemetry turned off.